`access_type` on a Claude API user profile describes how an end customer relates to you. Set it to `"passthrough"` when the customer buys API access from you. Leave it out when the customer uses your product, and the default, `application`, applies. A Python example for a customer that buys access:

```python
profile = client.user_profiles.create(
    name="Example Corp",
    access_type="passthrough",
    external_user_details={"reference_id": "cust-123"},
)
```